**Q: I've shipped video apps before and usually pin a resolution. What does the Zoom Video SDK for Windows offer, and is there a suggested default?**

A: Six values are available. Five are fixed: `ZoomVideoSDKResolution_90P`, `ZoomVideoSDKResolution_180P`, `ZoomVideoSDKResolution_360P`, `ZoomVideoSDKResolution_720P` and `ZoomVideoSDKResolution_1080P`. The Zoom plugin's video-sdk/windows skill describes 360P as a good balance and 720P as HD quality. The sixth, `ZoomVideoSDKResolution_Auto`, lets the SDK decide, and it is the option the skill recommends. With the Canvas API, which renders video straight to your window, you pass the value as the third argument:

```cpp
canvas->subscribeWithView(hwnd, ZoomVideoSDKVideoAspect_PanAndScan, ZoomVideoSDKResolution_Auto);
```